A freelance consultant, Yusuf, takes on data work for small clients and has little patience for learning a new syntax for each tool. Looking at a plugin for pipeline work, he asks what he would actually type to get something done.

The Data Engineering plugin in the Claude plugin marketplace is used by asking questions and giving commands in natural language. Its listing gives example prompts across the plugin's range:

- "Create a new DAG that ingests data from S3 into Snowflake every hour"
- "Why did my ETL pipeline fail last night?"
- "Trace the upstream lineage of the orders table"
- "Help me migrate this DAG from Airflow 2 to 3"
- "Set up a dbt project with Cosmos in my Airflow environment"

A DAG is an Apache Airflow pipeline. In order, these prompts cover authoring, failure diagnosis, lineage tracing, version migration and dbt integration, each stated as an ordinary sentence.